**Sign-in errors on direct connections in Claude for Microsoft 365**

A sign-in error on Bedrock direct, Vertex AI direct, or Foundry direct in the Claude Office add-in is a reason to check account assignment with the IT team. First, IT should confirm that the user's account is in the group assigned to the add-in. Second, if the organization requires assignment, IT should confirm that the account is also assigned to the add-in's enterprise application in Microsoft Entra ID.